**Q: Our managed `model` value wins in the terminal, so I figured it wins in Claude Desktop too. But new local Code tab sessions start on something else. Why?**

Your organization default model is probably set to override user selection. In that case, new local sessions in Claude Desktop's Code tab start on the organization default whenever the user can select it, even though the managed `model` key takes precedence in the terminal.

If your goal is to let users choose, removing `model` isn't enough. Also turn off **Always start with the default model and effort level** in **Organization settings > Models**, and turn it off in each custom role that has its own default.